A developer's agent is supposed to turn a game studio's repository into release notes, but the result ignores the house style. He isn't sure whether the style guide was ever attached, what the agent saved to memory, or whether an output file was written.

The **Resources** tab answers all of that. It belongs to the Inspector, the side panel in the Console session viewer for Claude Managed Agents. As a Developer or Admin, he goes to **Managed Agents**, then **Sessions**, opens the session and presses `d`. The tab shows:

- mounted files and repos,
- memory stores, with the memory changes made in that session,
- files in `/mnt/session/outputs`,
- skills under `/workspace/skills`.

He looks for the style guide among the mounted files, reviews the memory changes for that run, and checks `/mnt/session/outputs` for the release notes.